A freelance developer takes on Java contracts and keeps his laptop tidy. When he considers adding a plugin to Claude, he first asks which pieces come with it and whether any of them run on his own machine.

For MSApps Java LSP, the "What's included" list on its Claude marketplace page shows two items. One is the `java-lsp` skill, whose description tells Claude to use it whenever it needs semantic intelligence on Java source, such as compile errors, type info, go-to-definition, find-references or call-graph context. The other is a component named `java`, which carries the label "Runs on your computer". So the answer to his second question is yes: the `java` component runs locally. The plugin, made by MSApps, provides its Java code intelligence through the Eclipse JDT Language Server (jdtls).